# Field guide: what looks different on screen in Claude Code 2.1.361

Version 2.1.361 of Claude Code, dated January 6, 2027, altered several things a user sees while working. Each one is tied to a particular surface or provider.

| Where | What changed | Control |
|---|---|---|
| VS Code, new look | Context usage indicator showed from the first reply | `claudeCode.contextUsageThreshold` set to 50 restores the previous behavior |
| Bedrock, Vertex AI, Foundry, gateways | Invisible characters appeared as `U+` codes there too | `CLAUDE_CODE_SHOW_HIDDEN_CHARACTERS=0` |
| Claude API | Long tool calls streamed as written, even where feature flags don't load | `CLAUDE_CODE_ENABLE_FINE_GRAINED_TOOL_STREAMING=0` |
| Microsoft Foundry | Long file writes, edits and commands showed progress as Claude wrote them | `CLAUDE_CODE_ENABLE_FINE_GRAINED_TOOL_STREAMING=0` |

Having telemetry off is one case in which feature flags don't load, so the Claude API streaming improvement reached those users as well. A Foundry user was touched by two rows, the `U+` codes and the progress display, and each has a separate variable.

A related context change applied to Claude Code on the web. Most new cloud sessions that Claude starts were given the same auto-compact window as the user's own session. On auto that meant 400K, where it had been 1M. The `/autocompact` command changes the window.